**Q: Our team has years of win/loss notes and deal chatter. Will the competitive-brief skill use any of that, or just public sources?**

It can use internal material, provided the relevant tools are connected. The competitive-brief skill in Anthropic's product-management plugin refers to these tools with the placeholders `~~knowledge base` and `~~chat`. When a knowledge base is connected, the skill tells Claude to search it for existing competitive analysis documents, find win/loss reports or sales battle cards, and pull prior competitive research. When a chat tool is connected, Claude is told to search sales or product channels for mentions of competitors and to find recent deal feedback that involves them. Both searches supplement the web research that the skill also specifies.